**`product_surface` values added to the Compliance API in beta**

`product_surface` is the value that tells which product a session came from in the Compliance API's local session endpoints, which cover sessions on users' machines. On August 26, 2026, those endpoints started returning two more kinds of transcript, in beta for Claude Enterprise organizations. Claude Science sessions used `claude_science`. Claude for Microsoft 365 sessions in Excel, PowerPoint, Word, and Outlook used values beginning with `office_agents`. Access relied on the existing Compliance Access Key and the `read:compliance_user_data` scope.